**Who may run the MCP conformance suite**

The Model Context Protocol (MCP) conformance suite, the set of executable tests for the specification's normative requirements, is open to more than the official SDKs. SEP-2484, created on 2026-03-27, states that any implementation may run it and report a compliance percentage. That covers official SDKs, community SDKs and custom deployments alike.